An admin who needs a host list for the firewall team can have Claude Desktop on third-party (3P) generate one as a text file. The list is calculated from the current settings, and for the version it's exported from it takes priority over Anthropic's published tables of hosts when the two differ. Some additional hosts must still be appended by hand, for example for optional features or Windows certificate checks. To get the file, open the in-app configuration window and go to **Egress**.